**Enterprise Admin API key lifetime and personnel changes**

An Enterprise Admin API key is what a Claude Enterprise organization uses to call the beta Claude Tag API, which manages Claude's settings in Slack. The primary owner creates it with the `read:claude_tag` scope, adding `write:claude_tag` when changes are needed. Creating the key doesn't tie it to that person. It is the organization's property, so requests made with it go on succeeding after the creator has left.